**Worked Example: Building a Background File on One Drug with Arca Life Sciences**

Suppose an analyst wants a public-record profile of a marketed drug and has added the Arca Life Sciences plugin (Arca FDA, Trials & PubMed) to Claude. The work can follow the plugin's coverage areas in turn.

**Step 1: Labeling.** The analyst begins with drug information. The plugin covers drug labels, package inserts, prescribing information and boxed warnings, as well as DailyMed and lookups in the NDC directory.

**Step 2: Competition and supply.** Next come the Orange Book and Purple Book, patents and exclusivity, generic drugs, biosimilars and drug shortages. Product-specific guidance and postmarketing requirements belong to the same area, as does published evidence on drug interactions.

**Step 3: Regulatory history.** FDA records are the third stop. Approvals, Drugs@FDA and openFDA are covered, together with warning letters, complete response letters (CRL), Form 483, inspections, import refusals and enforcement reports.

**Step 4: Evidence.** For trials, the analyst searches ClinicalTrials.gov, phase 3 trials included. For literature, the plugin searches PubMed and Europe PMC, taking in systematic reviews, meta-analyses, open access papers and citation counts. CDC data is available if a public health angle matters.

**Step 5: Noting the limits.** The finished file holds only public material, because the plugin cannot see non-public FDA correspondence, private documents or patient data. If the findings lead to a report or a submission, the plugin cannot file it. The analyst labels the file as research material, since the plugin's output is not medical advice.